**`IncreaseRequests.Approve` in the Anthropic Go SDK (beta)**

`client.Beta.Organization.SpendLimits.IncreaseRequests.Approve` approves a spend limit increase request. The beta method in the Anthropic Go SDK takes three arguments: a context, the `spendLimitIncreaseRequestID` string, and a body of type `anthropic.BetaOrganizationSpendLimitIncreaseRequestApproveParams`. It sends POST /v1/organizations/spend_limit_increase_requests/{spend_limit_increase_request_id}/approve and returns `(*anthropic.BetaOrganizationSpendLimitIncreaseRequestApproveResponse, error)`, a response type specific to approval.

```go
var body anthropic.BetaOrganizationSpendLimitIncreaseRequestApproveParams
res, err := client.Beta.Organization.SpendLimits.IncreaseRequests.Approve(
	ctx, spendLimitIncreaseRequestID, body,
)
```